Before relying on an approval question for extensions that Claude writes, a fintech's security lead wants to know how it could be sidestepped.

The README of `sec-default`, Claude Code's built-in security default for organizations, lists known limits of its `forceHotReloadPrompt` option, which asks before mods in a session's dev-mods folder load. The question goes through `$.ui.ask`, so a person's own already loaded mod, or a host, can answer it. The yes sits in a file under the plugins directory that anything running as the person can write, including Claude's Bash and Write tools in bypass mode and in auto while its classifier runs.

It covers mods, not what Claude runs through Bash. A mod written into a `--plugin-dir`, another hot-reload folder, or the installed-plugins store with a registry entry gets no question. If `sec-default`'s own module fails to load, it judges nothing, and mods load unasked.